An online-magazine reader keeps its tap zones as 0-to-1 fractions so they work on any screen. In testing, a zone that should touch the bottom of the page stops at about 0.993. The developer had divided Claude's pixel coordinates by 924×1316.

That figure is the padded size. After resizing, Claude extends each image on the bottom and right to the next multiple of 28 px, and the extension is empty. The page itself, a 1075×1520 scan resized by a standard-tier Claude model, occupies 924×1307. The resized dimensions are always the right divisor, for normalizing and for rescaling to the original alike; the padded ones scale every coordinate by a small amount.

```python
resized_w, resized_h = 924, 1307  # not 924, 1316
x1, y1, x2, y2 = box
fractions = [x1 / resized_w, y1 / resized_h, x2 / resized_w, y2 / resized_h]
```

In this Python snippet, `box` is a pixel box that Claude returned.